Halfway through diagnosing a rattling engine, a car-maintenance advisor tries to condense its chat and gets nothing back. The developer has to decide what the code does next.

On-demand compaction on the Claude API (beta `compact-2026-09-04`, `"compaction": {"type": "summarize"}`) can return a 200 with empty `content` and no `compaction` block. The `stop_reason` on that response suggests the remedy: resend with more room or with fewer messages. A `max_tokens` stop means the summary was cut off, which points to a larger `max_tokens` (16,000 or more is the recommended setting). A `model_context_window_exceeded` stop means the summarization prompt did not fit, which points to fewer messages, still taken exactly from a request that was already sent.

A retry is optional. The advisor can keep its full history and carry on answering the driver with no summary at all.